**A colleague told me the `anthropic-version` header is mandatory when fetching an RBAC Role from the Claude API. Is that right, and what value should go in it?**

For the Get RBAC Role endpoint, `GET /v1/organizations/rbac_roles/{rbac_role_id}`, the `anthropic-version` header is optional. It takes a string. Anthropic's own example request does include it, with the value `2026-10-21`:

```bash
curl https://api.anthropic.com/v1/organizations/rbac_roles/$RBAC_ROLE_ID \
    -H 'anthropic-version: 2026-10-21' \
    -H "Authorization: Bearer $ANTHROPIC_API_KEY"
```

So your colleague is mistaken about it being required here, though sending `anthropic-version: 2026-10-21` matches the documented call. This beta endpoint belongs to the RBAC Roles API, which is open to Claude Enterprise organizations only.